# Decision Guide: What Context a Clearance Run Uses in ip-legal

The `clearance` skill in Anthropic's IP Counsel plugin (`ip-legal`, in the anthropics/claude-for-legal repository) runs a first-pass trademark triage. Its context depends on the answers to three questions.

**Is the practice profile configured?** The skill first reads `~/.claude/plugins/config/claude-for-legal/ip-legal/CLAUDE.md`, the file describing the user's practice.

- If the file is filled in, the skill takes the role (lawyer or non-lawyer, which alters the work-product header and the non-lawyer gate), the "registered in" and "enforce where" jurisdictions as defaults, the available integrations, and the decision posture on subjective legal calls.
- If `[PLACEHOLDER]` or `[Your Company Name]` remains, the user gets two choices. One is `/ip-legal:cold-start-interview`, a 2-minute setup. The other is saying "provisional," which applies generic defaults (US jurisdiction, middle risk appetite, lawyer role, no playbook) and tags every output `[PROVISIONAL — configure your profile for tailored output]`.

**Are matter workspaces enabled?** These keep context and outputs per legal matter. For in-house users the default is off, and practice-level context applies.

**If enabled, is a matter active?** If not, the skill asks the user to run `/ip-legal:matter-workspace switch <slug>` or say `practice-level`. For an active matter, it loads `matter.md` and saves outputs under `~/.claude/plugins/config/claude-for-legal/ip-legal/matters/<matter-slug>/`. Reading another matter's files is forbidden unless `Cross-matter context` is `on`.

After the profile is read, the workflow continues in a set order: intake (mark, goods or services, classes, jurisdictions, visual stylization), a knockout check for intrinsic bars, a similar-marks search, the likelihood-of-confusion factors, and a triage memo with the header for the user's role. Recommended next steps finish the memo, followed by the non-lawyer gate when the role is non-lawyer.